Three things happen when a Claude model tier meets an eval's required score during a cost search. Its configuration becomes the one to beat, with its cost noted as c*. The same tier's higher effort levels are removed from consideration. The search then drops to the next tier down, restricted from then on to configurations projected below c*. The first run in this sequence is the top cost-plausible new-generation tier at low effort. These steps are the entry point and pass rule of the model × effort cost walk.